# Decision guide: where in Slack to ask Claude Tag

With Claude Tag (Claude in Slack), the place where you type a request decides which services and conversations Claude can reach. Choose the place according to what the task needs.

**The task needs a service that an admin attached to a channel.** Ask in that channel. A channel session works with the connections an admin attached to it.

**The task needs one of your own claude.ai connectors.** You have two options. A one-to-one direct message runs on your own claude.ai account and uses that account's connectors. In a channel, Claude can also use your personal connectors for your own tasks, but only after you allow it.

**The task needs something found in a public channel.** Claude can search a public channel without being a member. Reading the channel directly requires an invitation. This is why one reply may quote findings from a channel and a later one may say "I can't access that channel," usually with no change in access. For direct reads, run this in the public channel's message box (Slack rejects it inside threads), then ask again in a new thread:

```
/invite @Claude
```

**The task needs the contents of a private channel.** Ask inside that channel, and invite Claude first if it isn't a member. No other location works. Claude can't read a private channel from another channel or from a DM, even when it is a member. The invite lets Claude work within the private channel and doesn't open the channel to requests made elsewhere.